**We already run compaction on a long-lived Claude API agent. Would adding context editing and memory be redundant, or conflict with it?**

Neither. The three patterns cover different needs, and many long-running agents use all of them. Take an agent migrating a codebase over several days:

- **Context editing** prunes stale turns, clearing old tool results and completed thinking blocks at configurable thresholds without summarizing.
- **Compaction** summarizes earlier context into a compaction block, server-side, when the conversation nears the context window limit.
- **Memory** has Claude read and write files in a memory directory, so progress notes persist across sessions and process restarts.

Your compaction setup handles the size limit within a session. It leaves routine pruning to context editing and cross-session persistence to memory.